When Claude Security launched in public beta, Anthropic also shared a group of technology and services partners that were building on Claude Opus. By May 21, 2026, several of their offerings had gone live. Anthropic reported this, along with the partners' early results in finding and fixing vulnerabilities, in an article published that day under the title "How our partners are putting Opus to work for cybersecurity".